**Reminding Claude to check on background subagents**

Claude Code does not remind Claude about background subagents that are still running unless you configure a schedule. On v2.1.283 or later, two environment variables together produce the reminders. `CLAUDE_AUTO_BACKGROUND_TASKS` has to be `1`, and `CLAUDE_CODE_WORKER_CHECKIN_SCHEDULE` supplies the wait, in seconds, that comes before each one.

```bash
export CLAUDE_AUTO_BACKGROUND_TASKS=1
export CLAUDE_CODE_WORKER_CHECKIN_SCHEDULE=1800
```

With these values, Claude Code waits 1800 seconds ahead of every reminder to look in on unfinished subagents.